**Why a strict proxy schema hurts preserved thinking**

Users of a Claude API wrapper may be unable to select `"drop_block"`, the mode that drops mismatched thinking blocks so requests succeed, if the wrapper's options schema refuses keys it does not recognize. Rewriting causes a related problem: changes made in the middle layer count as edits to the conversation, hidden from the people who would have to repair them. A well-behaved library, proxy or gateway relays `anthropic-beta` and `thinking.block_binding` as received and returns `input_transformations`.